A moving company's developer is writing tooltips for an internal page that controls when Claude speaks in Slack. Her drafts say "never replies unless tagged" and "every post gets its own thread". Both promise too much.

In the Claude Tag API (beta, Claude Enterprise organizations only), `reply_mode` is an object with one of four types, for example:

```json
{"type": "mention_only"}
```

Two types have exceptions that belong in the tooltips:

* **`mention_only`** (**Only when @-mentioned** in claude.ai): Claude replies when a person @-mentions it. It can also reply unmentioned in a thread that it's already part of. In a code channel, one started from another channel, it replies to a person's messages with no mention.
* **`thread`** (**Start a thread session for every top-level message**): Claude starts a session in a thread under each new top-level message from a workspace member, but some messages don't start one.